Sofia is batching events for a tutoring agent. Her draft request opens with two operator notes, one on the student's level and one on the exam date, followed by the student's question. The layout feels natural, but it breaks the rules for such notes.

In Managed Agents (beta) on the Claude API, those notes are system message events, which add privileged context as a `role: "system"` turn. The Send Events endpoint, `POST /v1/sessions/{session_id}/events`, sets three conditions:

- A request holds at most one system message.
- It must be the final event in the `events` array.
- It must immediately follow the `user.message`, `user.tool_result` or `user.custom_tool_result` that it accompanies.

Sofia merges both notes into one system message and reorders the array: the student's `user.message` comes first and the system message comes last. This works only on models that accept mid-conversation system messages.